A water utility's engineer ran the new leak-triage instructions by themselves in a clean Claude setup, and every test query passed. She asks for sign-off to put them into the call-center assistant, which already has outage and billing procedures.

Half of the testing is still missing. The instructions are an Agent Skill, and the test stage of the Skill lifecycle requires evaluations in two settings: in isolation, with the Skill alone, and alongside existing Skills, which is called coexistence testing. Production approval follows only after three things are verified: triggering accuracy (the Skill activates for the right queries only), output quality (results are correct and useful), and no regressions across the active Skill set. She therefore loads leak triage together with the outage and billing Skills and evaluates again.